**Q: We feed PDF manuals to Claude through the Claude API with citations on. It'd be lovely to tell readers which pages to flip to. Is that information in the response?**

It is. PDF documents are cited in the page location format, so their citations have the type `page_location`. That type carries two page fields, `start_page_number` and `end_page_number`. Since other document types produce other citation formats, test the type before reading those fields, as this Python loop over a text block's citations does:

```python
for citation in content.citations:
    if citation.type == "page_location":
        print(
            citation.document_title,
            citation.start_page_number,
            citation.end_page_number,
        )
```

Each citation also includes `cited_text`, so you can display the passage next to the document title and page numbers.